# Two engineers discuss leaving Bedrock for Claude Platform on AWS

**Priya:** Our reporting tool already calls Claude through Amazon Bedrock. What would Claude Platform on AWS add?

**Tomás:** Anthropic runs the stack there instead of AWS, and it exposes the Claude API. For us the biggest item is Agent Skills for document generation. They produce PowerPoint, Excel, Word and PDF files, which is what the tool delivers.

**Priya:** We also compute figures before building the slides.

**Tomás:** Code execution covers that. It runs in Anthropic's managed sandbox.

**Priya:** How quickly do new models show up?

**Tomás:** Typically the same day as on the Claude API, for features as well as models. "Typically" matters. The platform has documented feature limitations, so check those before planning around a launch.

**Priya:** Does that include betas?

**Tomás:** More Claude API beta features are available than on Bedrock, and you turn them on with the `anthropic-beta` header. The same limitations apply to them.

**Priya:** The on-call team will ask about visibility.

**Tomás:** They get the Claude Console, which shows quotas and usage analytics, and they can go to Anthropic directly for support.

**Priya:** And what can I tell the infrastructure group stays put?

**Tomás:** Three things. AWS IAM with SigV4 signing is still an authentication method, AWS still invoices us, and the spend still counts toward AWS commitment retirement. One detail under the invoicing point does change: billing moves from a native AWS service to AWS Marketplace.